Priya runs platform operations at a logistics company. Months ago a colleague connected a cloud bucket to their Claude organization and labeled it "test", and that label now misleads everyone who reads her inventory reports. She wants a better label on the same bucket.

The Claude API calls this resource External Storage: a bucket in the organization's own cloud account that Anthropic writes inference data to. The beta organization endpoint Update External Storage, `POST /v1/organizations/external_storage/{external_storage_id}`, renames it or clears its name. Priya puts the storage ID in the path and the new label in the body:

```bash
curl https://api.anthropic.com/v1/organizations/external_storage/$EXTERNAL_STORAGE_ID \
    -H 'Content-Type: application/json' \
    -H 'anthropic-version: 2026-10-21' \
    -H 'anthropic-beta: efs-2026-10-01' \
    -H "Authorization: Bearer $ANTHROPIC_API_KEY" \
    -d '{"display_name": "freight-production"}'
```

Sending `null` for `display_name` would remove the name instead of replacing it.